An engineer is about to export his Claude Desktop data and drop the file in a shared team folder. One file attached to an old chat contains a database password, and he asks his administrator whether it would travel with the export.

It would. In third-party (3P) deployments, Claude Desktop v4.23118.0 (2026-11-05) changed `claudeAiImport.exportEnabled` so that an export also holds attached files, projects and their files, memory, scheduled tasks, saved skills, uploaded plugins, some preferences and local MCP servers. Passwords or API keys inside those items are included. Two things are left out: sign-ins, and the variable values of the local MCP servers. His attached file would be exported with the password in it, so he should account for that before sharing the export.